**Releasing every video at once (Zoom Video SDK, Windows)**

Full cleanup in the Zoom plugin's Windows rendering example uses two separate loops for remote participants. The first walks `m_userCanvases` and calls `unSubscribeWithView` on each canvas with its matching window. No remote window is destroyed until that loop has finished, and then the second loop and the map clearing run:

```cpp
for (auto& pair : m_userWindows) {
    DestroyVideoWindow(pair.second);
}

m_userCanvases.clear();
m_userWindows.clear();
```

Before either loop, the local user's video is unsubscribed and its window destroyed, with `m_selfVideoWindow` and `m_selfCanvas` set to `nullptr`. The whole sequence is `VideoCanvasManager::UnsubscribeAll()`.